An "Anyone with the link" Claude artifact shows less to visitors from outside your organization and to visitors who haven't signed in. They see the artifact, but parts that use connected apps or Claude don't work, and they can't see or add comments. If the artifact saves information, outsiders can read it after signing in to Claude but can't change it. People who aren't signed in can't see that information at all. On Pro, Max, and Ultra plans, "outside your organization" means anyone other than you, the owner.